**The client builder's `timeout` method in the Anthropic Java SDK**

`timeout` on `AnthropicOkHttpClient.builder()` sets the default timeout for all method calls made with the resulting client. It takes a `java.time.Duration`. This Anthropic Java SDK example makes 30 seconds the default for the client's Claude API calls:

```java
import com.anthropic.client.AnthropicClient;
import com.anthropic.client.okhttp.AnthropicOkHttpClient;
import java.time.Duration;

AnthropicClient client = AnthropicOkHttpClient.builder()
    .fromEnv()
    .timeout(Duration.ofSeconds(30))
    .build();
```

A limit for just one request goes in `RequestOptions` on that call.